**Q: Which environment variable do the Anthropic SDK and the `ant` CLI need for usage and cost reports? Our CI image already defines `ANTHROPIC_API_KEY` for other jobs.**

That depends on the credential the reporting job uses with the Usage and Cost Analytics API (beta):

- **A key:** set `ANTHROPIC_API_KEY` to that key.
- **An access token:** set `ANTHROPIC_AUTH_TOKEN`, and unset `ANTHROPIC_API_KEY`.

The variable in your CI image matters in the second case. When both are set, the SDK and the `ant` CLI use the key and ignore the token, so clear it for that job:

```bash
unset ANTHROPIC_API_KEY
export ANTHROPIC_AUTH_TOKEN="<your token>"
```